Before estimating a ticket, the backend lead of a weather-alerts app wants to know whether Anthropic's signed access-event history uses a private file format that only Anthropic's code can read.

It uses an open one. The Access Transparency transparency log on Claude Platform follows C2SP tlog-tiles, a specification published at https://c2sp.org/tlog-tiles. Under it, a log is served as signed checkpoints, which are statements committing to all entries so far, plus tiles, which are static and cacheable sets of hashes and entries. A client fetches the hashes and can compute every proof itself.

For the estimate, this means tooling built for tlog-tiles can parse the log's checkpoints, tiles and proofs. The lead should still leave room for change: the log is in beta, its endpoints and response shapes may shift, and it is part of Access Transparency, which is available to eligible customers.